A display setting for thinking cannot move Claude's first usable output ahead of the thinking itself. On the Claude API, when the model thinks first, the first text or tool call arrives only once that thinking is done, whatever the setting. Time to first visible output, the wait for that usable output, can then be many seconds longer than time to first token, which ends at the first token of any kind. A display setting is also not risk-free for latency, since it can delay the first text.